CodeLayer is a product from HumanLayer, a Y Combinator F24 startup. It helps teams run multiple Claude agent sessions in parallel using worktrees and remote cloud workers. As of Anthropic's November 2025 article, HumanLayer had closed several large pilots since the start of Q4 2025, across engineering teams of all sizes, to deploy these tools and workflows, all of them built with Claude Code.